**Switching from a human grader to Claude without rewriting the eval**

Instructions written to tell a person what to look for in an answer can guide a model just as directly. In "Building evals", a Claude Cookbook recipe published March 3, 2024, the open-ended questions and the completions already collected for human grading are reused unchanged when Claude takes over the scoring. What Claude receives as its rubric, meaning the criteria for correct and incorrect, is the text describing what a right response must include. That text is each question's "golden answer".